**Does sequence really matter in a Claude cost-reduction search? I'd rather jump straight to comparing models, since I already have an eval.**

Sequence matters, and the order is fixed. Each step is placed where it is because running it later corrupts or wastes the steps in between.

Step 0 is caching health. Before you compare anything, confirm that cache breakpoints are set, that the cached prefix has no dynamic content, and that `cache_read_input_tokens` is nonzero in responses. Step 1 audits your existing prompt and request configuration, and Step 2 explores model × effort combinations.

If you start with model comparisons and only later find that the prompt cache was broken, those cost numbers were inaccurate and the runs were wasted. The cache check also repeats after every model or effort decision.